Hamid is a student writing his first Python scripts against the Claude API. He types out a role-and-content dictionary each time he adds a turn to a conversation, and he keeps mislabeling who said what.

Claude Academy's "Building with the Claude API" course wraps this step in two small helper functions. Each takes the list of messages and a piece of text, then appends a dictionary with the correct role:

```python
def add_user_message(messages, text):
    user_message = {"role": "user", "content": text}
    messages.append(user_message)

def add_assistant_message(messages, text):
    assistant_message = {"role": "assistant", "content": text}
    messages.append(assistant_message)
```

Hamid starts with `messages = []`. He calls `add_user_message` for his own prompt and `add_assistant_message` for text on Claude's side of the conversation. Both functions change the list in place and return nothing, so he keeps passing the same list along.